Bookkeeper Anneliese had Claude in Chrome, the browser extension for paid subscribers, sort her Google Drive into folders. Three annoyances remain: several copies of the same budget, files nobody has touched in ages, and names like "Document (3)".

Follow-up prompts in the same conversation deal with each. Once she has checked the flagged list and confirmed which version to keep, Claude can move duplicates to the trash in bulk or one at a time: "Move the duplicate files you found to the trash. Keep the most recent version of each." For stale material, she asks it to move everything not opened in over a year to an Archive folder, which clears her main view without deleting anything. For vague names, she asks Claude to rename the files based on what is actually in them, which makes searching easier later.